**Q: How can I tell whether my Azure managed identity gets v2.0 tokens, and that my Anthropic federation rule will match them?**

Request a sample token from the platform's local token endpoint and decode its payload before you rely on the rule for Claude API access. A v2.0 Microsoft Entra token looks like this:

```json
{
  "iss": "https://login.microsoftonline.com/<TENANT_ID>/v2.0",
  "sub": "9f8e7d6c-1a2b-3c4d-5e6f-...",
  "aud": "<APP_ID>",
  "oid": "9f8e7d6c-1a2b-3c4d-5e6f-...",
  "tid": "<TENANT_ID>",
  "azp": "<IDENTITY_CLIENT_ID>",
  "ver": "2.0",
  "exp": 1775527120
}
```

Confirm that `ver` is `"2.0"`, that `iss` contains your tenant ID and ends in `/v2.0`, and that `sub` and `oid` are identical. Compare the values with what your rule matches. If `ver` reads `1.0`, the claim names and values differ from those shown, so account for that before continuing.